**I'm new to the Claude Tag endpoints and keep seeing "Bundle Domain". Is that a domain name my organization registers?**

No, it is a network rule that belongs to a Bundle. In the beta Claude Tag part of the Claude API, a Bundle Domain either allows or blocks requests, and it does so in the sessions that can use that Bundle.

The API represents one as a `BetaClaudeTagBundleDomain` object, and you can recognize it in JSON by its `type` value, `"bundle_domain"`. The rule has two main parts. Its `match` describes the requests it covers, using hosts, HTTP methods, path patterns, and ports. Its `action` says whether those requests are let through or refused.